**How to get images and text out of a PDF with pypdfium2**

pypdfium2 gives Python programs access to PDFium, Chromium's PDF library, and is available under an Apache/BSD license. The PDF skill reference in Anthropic's anthropics/skills repository presents it as a PyMuPDF replacement that is excellent at fast rendering and image generation. The steps below follow that reference.

**Step 1: Open the document.** Import the package as `pdfium` and pass the file name to `PdfDocument`.

```python
import pypdfium2 as pdfium

pdf = pdfium.PdfDocument("document.pdf")
```

**Step 2: Render one page.** Pages are indexed from zero, so `pdf[0]` is the first. Calling `render()` returns a bitmap, and `to_pil()` converts the bitmap into a PIL image that can be saved. Setting `scale=2.0` gives higher resolution, while `rotation=0` leaves the page unrotated.

```python
page = pdf[0]
bitmap = page.render(scale=2.0, rotation=0)
img = bitmap.to_pil()
img.save("page_1.png", "PNG")
```

**Step 3: Render every page.** The document object can be looped over directly. This version uses a scale of 1.5 and writes JPEG files at quality 90, named `page_1.jpg`, `page_2.jpg` and so on.

```python
for i, page in enumerate(pdf):
    bitmap = page.render(scale=1.5)
    img = bitmap.to_pil()
    img.save(f"page_{i+1}.jpg", "JPEG", quality=90)
```

**Step 4: Extract the text.** Text comes out in two calls. First `get_textpage()` returns a text page object for the page, and then `get_text_range()` on that object returns the text.

```python
for i, page in enumerate(pdf):
    textpage = page.get_textpage()
    text = textpage.get_text_range()
    print(f"Page {i+1} text length: {len(text)} chars")
```